Olu's team at a design agency shares code across operating systems, and he needs to know which Zoom meeting features, such as polls, whiteboards and captions, exist only on Microsoft's desktop system.

The singleton hierarchy guide in the partner-built Zoom plugin (Anthropic's knowledge-work-plugins repository) groups the Zoom Windows Meeting SDK's Windows-only controllers under `IMeetingService`, guarded by `#if defined(WIN32)`. The group includes `IMeetingUIController`, `IMeetingRemoteController`, `IMeetingH323Helper`, `IMeetingPhoneHelper`, `IClosedCaptionController`, `IZoomRealNameAuthMeetingHelper`, `IMeetingSignInterpretationController`, `IEmojiReactionController`, `IMeetingAANController`, `IMeetingWhiteboardController`, `IMeetingDocsController`, `IMeetingPollingController`, `IMeetingRemoteSupportController`, `IMeetingIndicatorController` and `IMeetingProductionStudioController`.

Each of these is a Level 2 leaf, one step below the meeting service with nothing beneath it. Polling, whiteboard and closed captions are all on the list, so Olu plans them as Windows-only features.